**Our tool definitions won't change when we leave Claude Opus 4.5, so I figured the functions that receive Claude's arguments are safe too. Wrong?**

Don't assume they're safe. When Messages API code written for Claude Opus 4.5 or Claude Opus 4.1 moves to Claude Opus 5.6, the migration checklist has you check how it reads tool input, meaning the arguments the model supplies in a tool call. Unchanged tool definitions don't exempt you. Find each place where your code pulls values out of a tool call, and exercise it against Claude Opus 5.6 in a development environment. Only those two starting models have this item; Claude Opus 4.6 and newer Opus models, and the Sonnet starting models, don't.